For a recruiting tool that turns job descriptions into structured interview plans, the shortlist of models held only Claude Sonnet and Claude Opus options turned up to think harder. The developer left Claude Fable 5.1 off, assuming it could not compete on price.

That assumption is worth testing. Claude Fable 5.1 has an effort setting, which trades off intelligence, latency, and cost. At its `low` level, the model is often competitive with Claude Opus and Claude Sonnet models on cost per task while scoring higher. Wherever the plan is to run a smaller model at a higher effort level, Claude Fable 5.1 at `low` belongs in the comparison.

The developer adds it as a row in the eval and measures cost per finished plan along with the score. One caution applies: at `low`, Claude Fable 5.1 calls search and retrieval tools less often.